A Zoom REST test request should come back as JSON, either with HTTP 200 or with a clear JSON error code, and never as an HTML error page. Two requests test for this: one confirms the token reaches its account context, and the other lists meetings to check the response schema.

```bash
curl -X GET "https://api.zoom.us/v2/users/me" \
  -H "Authorization: Bearer $ZOOM_ACCESS_TOKEN"

curl -X GET "https://api.zoom.us/v2/users/me/meetings?page_size=30" \
  -H "Authorization: Bearer $ZOOM_ACCESS_TOKEN"
```

They serve as the quick probes of the "REST API 5-Minute Preflight Runbook" in the partner-built Zoom plugin, part of Anthropic's knowledge-work-plugins repository.